Port 8080 is often the default for the HTTP receiver in a single-module Rivet setup, according to the Rivet SDK reference in the Zoom plugin for Claude. A developer can leave the port unset, because the setting is optional, or can choose it explicitly in the `.env` file. The standardized key for this single-module receiver port is `RIVET_PORT`. Setting it to that common default looks like this:

```env
RIVET_PORT=8080
```